# Rolling out Claude Code 2.1.345: an administrator's checklist

Claude Code is Anthropic's agentic coding tool for the terminal and IDE. Version 2.1.345 contains several items that administrators should handle, and one of them must be done before anyone updates.

**1. Register the sign-in redirect first.** The release adds Workforce Identity (Vertex AI) and Microsoft Entra ID (Foundry) sign-in to `/login`. It is for organizations managed in Anthropic's Enterprise Admin Console, and it replaces gcloud or az. If you administer Workforce Identity, register the redirect address that ends in `/gateway-sign-in/callback` with your identity provider before people update. Without it, they can't sign in.

**2. Move the cleanup keys on macOS.** In managed preferences profiles, `cleanupPeriodDays` and `desktopSessionCleanupPeriodDays` are ignored again when they sit under `Settings`, as they were before 2.1.341. Set them outside `Settings`.

**3. Decide on two new managed settings.**
- `permissions.webFetchAllowRulesSkipAsk` lets Claude fetch the sites that you allow without asking, even if a rule makes it ask about all others.
- `sandbox.allowManagedExcludedCommandsOnly` means that only admins can exclude commands from the sandbox.

**4. Review self-hosted runners.** Two items apply if your organization hosts its own runners for sessions. When a session resumes on a kept disk with `--push-outcome-on-release`, old copies of files can undo a teammate's work at commit time, so use a new disk for each session. The release also makes a breaking change to what Claude Code passes to git. If you put your own `git` script in git's place and it blocks what it doesn't know, sessions and plugin installs can fail.